**Testing a revised prompt**

To learn whether an edit helped, such as adding more specific instructions for Claude, you rerun the whole evaluation pipeline with the edited prompt and set its score beside the earlier one. This only becomes possible after the original prompt has a baseline score to compare against. Revising and rerunning in this way is the fifth and last step of the prompt eval workflow, which the Claude Academy course on Claude with Amazon Bedrock names "Change Prompt and Repeat".